A support technician keeps receiving tickets that say only "sign-in failed" from a Windows app with embedded Zoom meetings, and he wants the log to state the cause. The Zoom plugin's Windows SDK example, in Anthropic's knowledge-work-plugins repository, does this by switching on the `AuthResult` value passed to the `onAuthenticationReturn` callback. It handles five values. `AUTHRET_SUCCESS` means the app is authenticated, and the example sets its `g_authenticated` flag to true. `AUTHRET_KEYORSECRETEMPTY` means the SDK key or secret is empty. `AUTHRET_JWTTOKENWRONG` means the JWT (JSON Web Token) is invalid. `AUTHRET_OVERTIME` is an authentication timeout, and `AUTHRET_NETWORKISSUE` is a network connection issue. Any other value is printed as an unknown error. One case from the example shows the pattern he can ask the developers to copy:

```cpp
case AUTHRET_JWTTOKENWRONG:
    std::cerr << "[AUTH] ERROR: JWT token is invalid" << std::endl;
    break;
```